Before picking a model for the agent that repairs her veterinary-booking app's code, a developer ranks Claude versions by Anthropic's upgrade results and treats every gap as equally solid. The evidence behind the points is uneven. Anthropic's upgrade ladder on SWE-bench Pro, a coding benchmark, ran every model at its shipped defaults and counted all of them over the same 478 problems. Claude Fable 5 pools three runs. Claude Opus 5, Claude Opus 5.5, Claude Sonnet 5 and Claude Sonnet 5.5 have two runs each. Every other model, including Claude Opus 4.7, Claude Opus 4.8 and Claude Sonnet 4.6, rests on a single run. The subset's scores are not comparable to the public leaderboard. She can use the ladder to shortlist candidates, then test the upgrade on her own repair tasks and compare cost per completed task.